**Changing who an organization-owned Plugin is for**

Deciding which members get a Plugin that the organization owns can be done at two scopes in the Claude API: organization-wide, or for one RBAC Group. To create or alter the installation setting at either scope, send `POST` to `/v1/organizations/plugins/{plugin_id}/installation_settings/{target}`; this is Set Plugin Installation Setting. To take away the Plugin's own setting at that scope, send `DELETE` to the same path, which is Remove Plugin Installation Setting.